**Self-test: keeping the Claude API prompt cache useful through a long session**

The prompt cache lets a Claude API call reuse an already processed prefix. "Append-only" means adding to a conversation without altering what was sent before.

**1. A game-master bot must adopt new rules when players enter a new chapter. Where do the rules go?**
They go in a mid-conversation system message. Rewriting the `system` field edits content already sent, and that can restart the cache.

**2. One turn in a session needs a different effort setting from the rest. Which form of the change protects the cache?**
Per-message effort does, because it is append-only. A top-level effort change modifies a request setting, which can trigger a restart.

**3. History has grown too long. A colleague proposes dropping old messages in the client on each turn. What is the caching consequence, and what are the alternatives?**
The cache would restart on every turn. Context editing (clearing older content on the server) and server-side compaction (summarizing it) restart the cache only when they actually clear or summarize.

**4. Players often take a long break and then resume. Name three ways to cover the first request after the break, and say what they share.**
The options are pre-warming the cache, choosing a longer cache duration (TTL), and sending keep-alives. They all target the first request after a quiet spell, and they are all billed, so the cost of each belongs beside the seconds it saves when you compare them.